**I use a personal Claude account and a work organization on the same Android phone. Does flipping between them affect my custom widget?**

It can, depending on what the widget uses. For home screen widgets that Claude makes in the Claude app for Android, switching to another account or organization erases what you entered if the widget uses a connected app (a connector) or a scheduled task. A scheduled task is a recurring job Claude sets up in the chat for content such as a morning digest. The entries are saved only on that device and aren't in your backups, so note them elsewhere before you switch. These widgets are in beta on the Pro, Max and Ultra plans.